Live temperature and humidity readings sit at the very top of a greenhouse advisor's system prompt, above the growing manual, and the irrigation tool definitions are passed separately. The developer wants the unchanging material reused between Claude Messages API calls and wonders how to arrange it.

Claude prompt caching builds its prefixes in a fixed order: `tools`, then `system`, then `messages`. Each level builds on the ones before it, so a prefix ending in `system` includes the tool definitions, and one ending in `messages` includes both earlier levels.

Static content goes at the beginning: tool definitions, system instructions, context and examples. The developer keeps the manual in `system`, adds `"cache_control": { "type": "ephemeral" }` to its final block to mark where the reusable content ends, and moves the sensor readings into the user message. The cached prefix then covers the tools and the manual.